The shell scripts behind a logistics company's shipment-summary tool call the Claude API with `curl`. They keep breaking on misplaced quotes in hand-typed JSON, and one of them contains a fragile loop that fetches a long list one page at a time.

The `ant` CLI, Anthropic's terminal tool for the Claude API, removes both chores. Where `curl` needs JSON written by hand, `ant` assembles the request body from typed flags or from YAML supplied on stdin (standard input). It also paginates list endpoints automatically, so the home-made paging loop can go.

A Messages API request written with flags looks like this:

```bash
ant messages create \
  --model claude-opus-5-6 \
  --max-tokens 1024 \
  --message '{role: user, content: "Summarize: three pallets delayed at the port"}'
```

The model, token limit and message each get their own flag.